**Q: Our team keeps its docs in Confluence, and I'm usually the one who writes up our engineering spikes for both managers and developers. Am I right that the Engineering Spikes plugin in the Claude marketplace handles that kind of split write-up?**

Yes, going by its Claude marketplace listing. The description says the Engineering Spikes plugin delivers "separate stakeholder and technical documents for Confluence," so the stakeholder write-up and the technical write-up are two documents rather than one combined report. The listing names two other jobs as well: planning timeboxed engineering spikes, meaning spikes held to a fixed time limit, and tracing evidence to decisions. The plugin is made by Lex from SigmaStudioz.